Linking a Security posture attestation to a person takes a second lookup, since the Compliance API's results identify the attester by user ID alone. List organization users returns the name and email address of every current member. The same ID also appears as the `actor`'s `user_id` on the attestation activity, which ties a control's attestation to the activity that recorded it. In the Security posture response, that ID is the `user_id` within `attested_by`.